The spreadsheet export from a meal-kit subscription assistant shows the word "None" where a flagged customer message should be, and the model column is empty too. The request itself raised no error, so the developer suspects his parser.

His parser may be fine. On Claude Platform, a message read (a Safety Cases API request to read a flagged message) can return without the text. When Anthropic can't return it, `details.content` is `null`, and `details.model` can be `null` as well, so his code has to tolerate both. In Python, with the response parsed as `body`:

```python
details = body["details"]
if details["content"] is None:
    print(details["content_unavailable_reason"]["type"])
```

The printed value says why the text is missing. To investigate such a message, he uses his own logs, which is the reason to log message IDs in the application.